A homeowner tells a renovation assistant, "We picked tile already, just sort out the bathroom." The assistant, built on Claude Fable 5, reopens the tile choice and lists five layouts that it won't use. This is overplanning on an ambiguous task, and a short instruction in the prompt keeps Claude Fable 5 from doing it:

```text
When you have enough information to act, act. Do not re-derive facts already established in the conversation, re-litigate a decision the user has already made, or narrate options you will not pursue in user-facing messages. If you are weighing a choice, give a recommendation, not an exhaustive survey. This does not apply to thinking blocks.
```

The instruction asks for action once the information suffices, leaves settled facts and decisions alone, and replaces a survey with one recommendation. Its last sentence exempts thinking blocks, so the limits cover only what the homeowner reads.